**New to FHIR here. What does it look like in JSON when one record points to a patient, and how is that different from storing something like a record number?**

These are two data types, and the fhir-developer skill in Anthropic's Claude for Healthcare plugin shows a pattern for each. A Reference points to another resource. It has a `reference` field in the form `ResourceType/id` and a `display` field:

```json
{"reference": "Patient/123", "display": "John Smith"}
```

An Identifier has a different pair of fields, a `system` URL and a `value`:

```json
{"system": "http://hospital.example.org/mrn", "value": "12345"}
```

In the first example, `Patient` is the resource type and `123` is the id. In the second, `12345` is the value and the URL is the system it goes with.